**Q: I came across something called Specter in the Claude marketplace. What is it?**

Specter is a plugin listed in the Claude marketplace under the heading "Company discovery & research." It lets you discover and research three kinds of subjects from inside Claude: companies, founders and investors. The information comes from Specter's own proprietary data and from what Specter calls live signals. The listing has an "Add to Claude" button, and the research then takes place directly in Claude. Among the plugin's tools are `find_company`, `find_investor` and `find_person`, along with profile tools such as `get_company_profile` and `get_investor_profile`.